**Assume the agent can see every variable you pass in**

Any environment variable given to a worker in a self-hosted Claude Managed Agents (beta) sandbox is readable by the commands the agent runs there. A launcher should therefore pass in as little as possible. Suppose a host starts sandboxes for sessions A and B. The credential Anthropic issued for session A goes to A's sandbox alone, B's sandbox never receives it, and the launcher does not log it. That credential is the work item's `secret`, forwarded as `ANTHROPIC_WORK_SECRET`.